The longest path in the Claude Platform Skills API, `/v1/skills/{id}/versions/{version}`, points at one version of one skill. It has two placeholders and needs both filled in: `{id}` takes the skill ID and `{version}` takes the version.

```http
GET /v1/skills/{id}/versions/{version}
DELETE /v1/skills/{id}/versions/{version}
```

Sent with `GET`, the request is Get Version and fetches that version. Sent with `DELETE`, it is Delete Version and removes that version.